# Access Control in the Plugins API

Of the five resources in the Plugins API for Claude Enterprise, three bear on who can use a plugin: installation settings, shares and plugin marketplaces. The other two are plugins and plugin versions. The five total 18 endpoints. Marketplaces have their own root, `/v1/organizations/plugin_marketplaces`, and the remaining four are reached under `/v1/organizations/plugins`.

**Installation settings** apply to organization-owned plugins. `GET /v1/organizations/plugins/{plugin_id}/installation_settings` reads who can use the plugin. To change that, `POST /v1/organizations/plugins/{plugin_id}/installation_settings/{target}` writes a setting for the whole organization or for a single group, and `DELETE` on that path takes either kind away.

**Shares** apply to a plugin that a member owns. `GET /v1/organizations/plugins/{plugin_id}/shares` reports who the member has shared it with. This is the resource's only endpoint, so a script can observe sharing but cannot alter it.

**Marketplaces** contribute a default. `POST /v1/organizations/plugin_marketplaces/{marketplace_id}` sets the default installation setting for the plugins in that marketplace. The ID comes from `GET /v1/organizations/plugin_marketplaces`, and `GET /v1/organizations/plugin_marketplaces/{marketplace_id}` retrieves a single marketplace. Content can be checked ahead of connection with a `POST` to `validate_repository` or `validate_archive` under the same root. Creating a marketplace, connecting it to a repository and deleting it all happen in claude.ai.

| Need | Resource | Writable through the API |
| --- | --- | --- |
| Access to one organization-owned plugin | Installation settings | Yes |
| Default for a marketplace's plugins | Plugin marketplaces | Yes |
| Recipients of a member's own plugin | Shares | No |